An analyst building a report notices that stored tickets carry fields nobody typed into the creation form, and wants to know which ones exist and which can be edited later. The Canopy build plan, from Anthropic's archived `riv2025-long-horizon-coding-agent-demo` repository, answers with two Zod schemas built on `CreateIssueSchema`.

The full `IssueSchema` adds `id`, a string `key` (example format "CAN-123"), `status` (default `'todo'`), `reporterId`, `sortOrder` (default 0), an optional `resolvedAt` and `timeSpent` (default 0). Edits go through `UpdateIssueSchema`, which makes the creation fields optional and adds four more:

```typescript
export const UpdateIssueSchema = CreateIssueSchema.partial().extend({
  status: z.string().optional(),
  sortOrder: z.number().optional(),
  resolvedAt: z.string().datetime().optional(),
  timeSpent: z.number().int().min(0).optional(),
});
```

So `status`, `sortOrder`, `resolvedAt` and `timeSpent` appear in the update shape, while `id`, `key` and `reporterId` do not.